**Q: How do I turn up logging in the Anthropic TypeScript SDK? And if I set it both in my environment and in code, which one wins?**

You have two controls for the log level: the `ANTHROPIC_LOG` environment variable and the `logLevel` client option. When both are set, the client option overrides the environment variable.

```typescript
const client = new Anthropic({
  logLevel: "debug" // Show all log messages
});
```

This client logs at `'debug'` whatever `ANTHROPIC_LOG` contains. If you want the environment variable to decide, leave `logLevel` out of the constructor.

All of the SDK's log messages are intended for debugging only. Their format and content may change between releases, so code that parses the log text could break when you upgrade.